`auto_raise` in a List Effective Spend Limits row (Claude API, `GET /v1/organizations/spend_limits/effective`, Claude Enterprise only, not Claude Console) describes an automatic raise of a limit. It is `null` unless `source` is the member's own per-user limit and that limit has an automatic raise. When present, it looks like this:

```json
"auto_raise": {
  "expires_at": "2019-12-27T18:11:19.117Z",
  "reverts_to": {
    "amount": "50000",
    "type": "amount"
  },
  "spend_limit_increase_request_id": "spend_limit_increase_request_id"
}
```

`expires_at` is an RFC 3339 datetime and can be in the past.